Priyanka helps maintain a plugin for Claude Code and has just merged a batch of fixes. She wants people who already installed it to be offered the new release, and she is unsure what triggers that offer.

The changelog of the code-modernization plugin, in the GitHub repository anthropics/claude-plugins-official, states the rule at its top. Each release gets a new number in `.claude-plugin/plugin.json`, and Claude Code only offers an update when that number changes. By the changelog's account, then, edits to other files do not produce an update offer while the number stays the same. To release in the way the code-modernization plugin does, Priyanka gives the release a new number in `.claude-plugin/plugin.json`.